House rules at a chess-results startup say that every tool definition gets a name, strict mode and sample inputs. The rules fail as soon as an engineer applies them to web browsing for tournament standings: the Claude API returns `invalid_request_error`.

The browser use tool is an Anthropic-defined client toolset, a single entry that supplies many member tools which the application executes. The minimal entry is:

```json
{ "type": "browser_toolset_20260801" }
```

It does not accept `name`, `strict: true`, `input_examples`, `defer_loading` on the entry itself, or a code execution caller in `allowed_callers`. The request also must not carry the `fine-grained-tool-streaming-2025-05-14` beta header.

The engineer exempts this entry from the house rules. `defer_loading` can still be set per member inside `configs`, with the same value for all enabled members. When streaming, each member's `input` arrives as one complete `input_json_delta`.